**HTTP Basic auth in Claude Tag when there's no password**

*A service we use does Basic auth with the API key as the username and nothing for the password. Can a Bundle credential handle that, or do I need to make up a password?*

Use the `basic` type, and don't invent anything. In the Claude Tag API (beta, Claude Enterprise only), a `basic` credential sends HTTP Basic authentication from two fields, `username` and `password`. Both are required and both are secret. An API key can go in `username` for services that expect it there, and `password` accepts an empty string:

```json
{
  "type": "basic",
  "username": "YOUR_API_KEY",
  "password": ""
}
```

Send that as the credential's `auth`. Keep the `password` field present even though it's empty.